**If I can't disable thinking on Opus 5.5, can I cap it with a tiny budget?**

*We do short classification calls from Ruby. Claude Opus 5.5 rejected `thinking: { type: "disabled" }`, so my next idea is to enable thinking with the smallest `budget_tokens` allowed.*

That request will fail too. On Claude Opus 5.5, Claude Opus 5.6 and Claude Sonnet 5.6, thinking is always on. The Claude API returns a 400 for `thinking: { type: "disabled" }` at every effort level, and it returns a 400 for a thinking budget as well.

Two forms are accepted, and they are equivalent: leave `thinking` out, or send `thinking: { type: "adaptive" }`. The control you're after is `output_config.effort`, which sets how deeply the model thinks. Its default on these three models is `medium`.